**Asked:** Is there an invite permission in the Claude Tag API that I can flip so only our vetted Slack channels get Claude? We review every channel first.

**Answered:** Any member can invite Claude to a public Slack channel, so the approach is an allowlist built from settings. With the Claude Tag API, which is in beta and available only to Claude Enterprise organizations, you turn Claude on explicitly in each approved channel and then make it off by default everywhere else.

Sequence matters here. Enable the approved channels first, because turning off the default also switches Claude off in channels that people are using at that moment. An approved channel that still relies on the default would lose Claude along with the rest.